The label selector `app.kubernetes.io/component=gateway` lists the pods to test when you check forward proxy use on a Helm install of a Claude Enterprise MCP tunnel:

```bash
kubectl -n mcp-tunnel get pods -l app.kubernetes.io/component=gateway
```

This list does two jobs. First, it tells you when to start: wait for the rollout to end and for the list to show no old pod. Second, it sets the scope: run the tunnel client's `doctor` command, which shows how the client connects to Anthropic, on every pod it contains.